A Team or Enterprise organization can keep Claude building Excel models, creating presentations and analyzing data while denying internet access to the code that Claude runs in its sandboxed container. In that configuration Claude relies only on packages that are already installed. Connectors and artifacts remain able to send data out, so they are not covered by it. Owners get this configuration for code execution and file creation by toggling Allow network egress off.